A coffee equipment maker wants to register a product name in Brazil and asks for a quick read on whether it clashes with a local competitor. The `/ip-legal:clearance` trademark skill in Anthropic's claude-for-legal repository includes confusion frameworks for the US, EU and UK only. For any other jurisdiction, it tells Claude never to apply US doctrine silently and to say: "I don't have [jurisdiction]'s confusion framework. Applying the US test would give you a wrong answer that looks right." Claude then offers three options: (a) it searches for the applicable standard, (b) the user routes the question to a trademark specialist in that jurisdiction, or (c) it notes the jurisdiction as out of scope. The rule follows from the skill's position that likelihood-of-confusion frameworks are jurisdiction-specific.